**What lets a tunnel client receive a tunnel's requests**

Any request sent to a Claude Enterprise MCP tunnel can land on any tunnel client that has connected with one particular credential. That credential has a name and a lifetime, which the Owner picks under **Expires in**, and claude.ai reveals its value only once. Because it expires, the Owner records the date. It is the connect token, made on the tunnel's page under **Connect tokens**.